**What must come before subscribing to a remote user's video**

A subscription to remote video in the Zoom Video SDK for Linux is a Level 4 step that rests on the levels above it. The pipe comes from a user picked out of `getRemoteUsers()` (Level 3), that list comes from the session returned by `getSessionInfo()` (Level 2A), and Level 1 consists of `CreateZoomVideoSDKObj()`, `initialize(init_params)` and `joinSession(session_context)`. This chain is shown in the Zoom plugin's complete navigation example, where `remote` holds the remote users.

```cpp
IZoomVideoSDKRawDataPipe* videoPipe = remote->GetItem(0)->GetVideoPipe();
videoPipe->subscribe(ZoomVideoSDKResolution_720P, videoDelegate);
```